The Code with Claude session on composing multi-agent systems with skills and MCP is built around a single design question: "When does logic belong in a tool, a skill, or a subagent?" Its listing on claude.com says attendees will learn a decision framework for answering it. The framework concerns placement, meaning which of those three building blocks should hold a given piece of an agent's logic.